While pruning unused Slack apps, workspace admin Misaki Vu considers removing the Claude app. She assumes that, because nobody has disconnected the workspace on the Claude side, its transcripts and memory would wait safely until a reinstall.

That assumption is wrong for Claude Tag, Claude's Slack integration. Uninstalling the app from a workspace in Slack deletes the same data as disconnecting the workspace, whether or not it was disconnected beforehand. That covers sessions and transcripts, memory, channel routines and their artifacts, the workspace's and channels' instructions and bundle bindings, and the links between members' Slack and Claude accounts.

Slack Enterprise Grid has an exception to this rule, so a Grid admin should look into it before uninstalling. Misaki's standalone workspace would lose its Claude data.